**Green CI, worsening answers**

Imagine a Claude application that extracts fields from reports, and a new client begins sending reports in a format no eval case covers. Every CI check keeps passing, since the test suite reflects only the reports on hand when it was written, yet answer quality slips. Catching this takes nightly grading of real requests, beginning with a 1 to 5% sample and adjusting that share to fit your traffic. The gradual decline being watched for is called drift.